**If we switch on memory in Claude for our team, can coworkers see what Claude remembers about me?**

They can't. On Claude Team and Enterprise plans, memory, if your organization turns it on, is private to each person. There is one caveat: memory is included in organization data exports. On both plans the Primary Owner, a role held by one person per organization, can run the organization-wide data export. Memory is therefore hidden from colleagues but still part of what that export contains. If you are writing an AI use policy for staff, state both points together: memory is private to each person, and organization exports include it.